For a path missing from the documented Claude API, you can send the request with the same Anthropic Python SDK client that handles your other calls. Its options, the retry setting for one, still apply. Pick the method named after the HTTP verb: `client.post` for a POST, `client.get` for a GET, and so on.

```python
import httpx2
from anthropic import Anthropic

client = Anthropic(max_retries=0)

response = client.post("/foo", cast_to=httpx2.Response, body={"my_param": True})
print(response.json())
```